A cost report that shows only dollars can hide a slowdown. Several ways of saving on the Claude API make results arrive later, and unchanged output quality gives no assurance of unchanged speed. If both the bill and the response time constrain the project, the report lists the time in seconds next to the amount in dollars. Among the levers to watch are re-running failures at higher effort and, above all others for added latency, batch processing.